A drone-mapping startup is about to move its agent's tool execution onto its own machines, and the two founders want a task list for the move. Claude Managed Agents (beta) supports this through self-hosted sandboxes, with security divided between both parties.

Anthropic secures the parts that it runs in every environment, self-hosted or not: session and work queue integrity, multitenant isolation, and agent-context minimization.

The founders take on the rest:

- hardening the sandbox image and runtime
- restricting network egress
- storing and rotating the environment service key, `ANTHROPIC_ENVIRONMENT_KEY`
- isolating untrusted workloads
- protecting each session's `secret` (`Secret` in C# and Go)
- limiting the permissions that tools run with
- retaining, redacting or deleting logs and session content
- cleaning up memory store copies left under `/mnt/memory/`